# Code review: a team environment script for Claude Code on Agent Platform

The script under review configures Claude Code for Google Cloud's Agent Platform, formerly Vertex AI. Its author wants Opus 4.8 as the primary model and assumes that background tasks, such as session title generation, run on Haiku.

```bash
export CLAUDE_CODE_USE_VERTEX=1
export CLOUD_ML_REGION=global
export ANTHROPIC_VERTEX_PROJECT_ID=YOUR-PROJECT-ID
export ANTHROPIC_DEFAULT_OPUS_MODEL='claude-opus-4-8'
```

**Comment 1: Haiku is not automatic here.** Background tasks use the small/fast model, which is normally Haiku-class. On Agent Platform, Claude Code uses the default Sonnet model for them, since some projects or regions may lack Haiku.

**Comment 2: this script moves them to Opus.** Pinning Opus without `ANTHROPIC_DEFAULT_SONNET_MODEL` is treated as selecting a primary model, because a project steering its own Opus may not have the built-in Sonnet enabled. Background tasks follow a selected model. The same happens with `--model`, `ANTHROPIC_MODEL`, the `model` setting, or a session that Claude Code starts on the `ANTHROPIC_DEFAULT_MODEL` value.

**Comment 3: suggested change.** Replace the last line with a primary model and a Haiku model. Setting `ANTHROPIC_DEFAULT_HAIKU_MODEL` is how Haiku takes over background tasks, and the ID must be available in the project.

```bash
export ANTHROPIC_MODEL='claude-opus-4-8'
export ANTHROPIC_DEFAULT_HAIKU_MODEL='claude-haiku-4-5@20251001'
```

**Comment 4: price.** Opus models carry a higher per-token price than Sonnet models, and a deployment with no pinned primary model pays the Opus rate too. If the team prefers Sonnet 5 as primary, set `ANTHROPIC_MODEL` to the full Sonnet 5 model ID.